**How a gap invalidates later thinking**

Code that skips some empty-looking thinking blocks and keeps others can leave a hole in the middle of a Claude API conversation. On preserved thinking models like Claude Sonnet 5.5 and Claude Haiku 5.5, every thinking block records its predecessor, so blocks after the hole become invalid. Skipping all of them avoids the gap, though Claude loses that reasoning. Removed blocks shouldn't be put back. The rule for leaving out thinking is to take the oldest blocks, the newest, or everything, and nothing from between.